**The IAM principal that switched on the Compliance API for our Claude Platform on AWS org should be able to read activities too, shouldn't it?**

Not on the strength of that permission alone. Enabling and reading are governed by separate IAM actions on Claude Platform on AWS.

To enable the Compliance API without the Claude Console, call Update Compliance Settings with AWS credentials. The principal needs `UpdateComplianceSettings` on `Resource: "*"`. Turning on the toggle in the Console needs that same action, along with the Admin role.

To read the Activity Feed, you again use AWS credentials, but the calling principal needs `ListComplianceActivities`. Grant that action to whichever principal does the reading. No Compliance Access Key or Admin API key is created for this setup.